**Q: Our C-suite likes AI, but it competes with other R&D priorities, and we have an annual AI budget plus an informatics team. I'm guessing that puts us in the middle tier of Anthropic's life sciences readiness index. Right?**

Correct on both counts. In the Life Sciences AI Adoption Index, from Anthropic's Enterprise AI Transformation Guide for Life Sciences, C-suite interest amid competing R&D priorities is Growing capability (3–4) for executive commitment. The level below treats AI as an IT or informatics project; the level above has a CEO championing AI across drug development with a multi-year commitment. An annual AI budget with a dedicated informatics team is also the middle level for budget and resources, between project-based funding tied to individual studies and multi-year investment with AI embedded in portfolio planning.